A RAG (retrieval-augmented generation) pipeline that sends retrieved chunks to Claude with citations enabled has to decide how finely those chunks should be citable. If individual sentences should be citable, each chunk goes into its own plain text document. If the Claude API should leave the chunks unsplit, or you prefer to control any extra splitting, they go into one or more custom content documents.